A chief technology officer asks why her team still wants budget for containment when every agent's rights have already been trimmed with care. Anthropic's guide "Zero Trust for AI agents" gives the reason: even with perfect access controls, a compromised agent can exploit the permissions it was granted to attack adjacent systems. The guide addresses this with resource boundaries, which are isolation mechanisms. They contain the blast radius, meaning the extent of damage from a compromise, in two ways. They prevent lateral movement between agents, so that an attacker in one agent cannot step across to another, and they limit what a compromised agent can reach. Among these mechanisms, the guide names identity-based isolation as the primary control and treats network segmentation as a backstop.